**Ending a temporary exception for direct API calls**

During a rollout at a shipping company, Arjun let his Claude Code self-hosted runners call Anthropic's API straight from their Linux VMs. Now he wants those calls to go through the self-hosted Agent Proxy (public beta) only. The exception lives in the `direct_api` set of the nftables runner egress rule, whose addresses the runner may reach on TCP port 443.

Closing direct access takes two steps. If he added an `elements = { <api-range> }` line to that set in `/etc/claude-runner-egress.nft`, he removes it, since that line keeps access open across reloads and reboots. Then he empties the set on the VM:

```bash
sudo nft flush set inet claude_runner direct_api
```